The Model Context Protocol, usually shortened to MCP, is an open standard that Anthropic created. Its job is to let AI applications connect with tools and data sources. Claude is one such application: MCP is the standard behind Claude's connectors, and a developer who wants Claude to reach a tool or a body of data can build an MCP server for it. The specification is open and published at modelcontextprotocol.io.